# Code review: a Python indexing script that uses Voyage AI

The pull request indexes a product knowledge base with the `voyageai` Python package. Its current text path looks like this:

```python
import voyageai

vo = voyageai.Client()

texts = ["Sample text 1", "Sample text 2"]
result = vo.embed(texts, model="voyage-4", input_type="document")
```

**Comment 1: the text path is fine.** `voyage-4` is a text embedding model, and `embed()` is the right method for it.

**Comment 2: tutorial videos need another method.** The description proposes changing the model string to `voyage-multimodal-3.5` for pages that mix text, images and video. The model choice fits, because it vectorizes interleaved text, images and videos and is described as the first production-grade video embedding model. Multimodal models are called with `multimodal_embed()` instead of `embed()`, so the call must change too.

**Comment 3: chunked manuals also need their own call.** `voyage-context-4` produces a vector per chunk that captures the context of the full document, with no manual metadata augmentation. Use `contextualized_embed()` for it.

**Comment 4: check the token budget for manuals.** The description assumes 120,000 tokens of context for `voyage-context-4`. That figure holds only with `enable_auto_chunking` set to `true`. Without it, all inputs together are limited to 32,000 tokens.

**Comment 5: ranking is a separate family.** A reranker receives a query plus a list of documents and returns them ordered by relevance. It is called with `rerank()`. `rerank-3` has the highest accuracy and is recommended for most applications.